The operations lead of a catering company wants a wall screen with a colored badge for each agent job, showing whether it is busy, waiting, recovering or over. Her developer currently guesses from the time since the last message.

The Claude API's beta Stream Events endpoint for Managed Agents, `GET /v1/sessions/{session_id}/events/stream`, reports session status directly:

- `session.status_running`: the session is actively running and the agent is working
- `session.status_idle`: the agent has paused and awaits user input
- `session.status_rescheduled`: the session is recovering from an error state and is rescheduled for execution
- `session.status_terminated`: the session has ended, due to either an error or completion

Because termination covers both endings, a terminated badge should not read "success". A separate event, `BetaManagedAgentsSessionErrorEvent`, indicates that a problem occurred during session execution, and the screen can flag it too.